A property manager's assistant has a finished PDF and needs to add one more page with a short note on it. She also wants her script to report how long the document was.

pdf-lib, a JavaScript library for creating and modifying PDFs, works on bytes: it loads them, changes the document and returns new bytes to write out. The PDF skill reference in Anthropic's anthropics/skills repository shows these steps, run inside an async function:

```javascript
import { PDFDocument } from 'pdf-lib';
import fs from 'fs';

async function manipulatePDF() {
    const existingPdfBytes = fs.readFileSync('input.pdf');
    const pdfDoc = await PDFDocument.load(existingPdfBytes);
    const pageCount = pdfDoc.getPageCount();
    console.log(`Document has ${pageCount} pages`);

    const newPage = pdfDoc.addPage([600, 400]);
    newPage.drawText('Added by pdf-lib', { x: 100, y: 300, size: 16 });

    const pdfBytes = await pdfDoc.save();
    fs.writeFileSync('modified.pdf', pdfBytes);
}
```

`getPageCount()` returns the number of pages. `save()` only produces the bytes, and `fs.writeFileSync` puts them in `modified.pdf`.